To tell which answer belongs to which street stall, a food market app's developer has been asking Claude to repeat the stall's name at the top of every menu summary, then parsing it back out of the text.

The Message Batches API makes that step unnecessary. Each request in a batch is given a `custom_id`, a label the developer chooses, and each result carries the `custom_id` of the request that produced it. Anthropic's Python example keys a dict by that value and prints it in ID order:

```python
results = {}
for result in client.messages.batches.results(batch.id):
    if result.result.type == "succeeded":
        msg = result.result.message
        results[result.custom_id] = next((b.text for b in msg.content if b.type == "text"), "")

for custom_id, summary in sorted(results.items()):
    print(f"{custom_id}: {summary}")
```

`client` is an `anthropic.Anthropic()` instance and `batch` has already ended. With IDs like `stall-a` and `stall-b`, `sorted(results.items())` lists the summaries by ID, and `results["stall-b"]` returns one directly.